Summaries of wind-turbine maintenance reports left out several gearbox faults, and the engineer responsible is about to message the agent for an explanation. The job was a dynamic workflow run on Claude Managed Agents (beta), in which the agent wrote a workflow that divided the reports among phases and threads.

Free evidence comes first, since none of the following needs a paid turn:

1. Read the run's phases in `workflow_run.created`.
2. For each thread, read its first input, the `agent.thread_message_received` event on that thread's own stream.
3. For each agent that the workflow defined, read the `system` on the thread's `agent`.

Together these show how the work was split and what every thread was initially told, for instance whether gearbox reports reached any thread. The next step, before editing the agent or the client code, is reading the workflow the run used, and that does cost a paid turn.